Priya is an integration engineer who has been asked to scope a small internal tool. Before estimating the work, she wants to know which operations Anthropic offers for handling the Artifacts that belong to her company's organizations.

The Code section of Anthropic's Compliance API covers this with four endpoints, all under the path `/v1/compliance/apps/code/artifacts`. List Code Artifacts lists Artifacts, two endpoints download content, and one deletes:

```
GET    /v1/compliance/apps/code/artifacts
GET    /v1/compliance/apps/code/artifacts/{artifact_id}/versions/{version_id}
GET    /v1/compliance/apps/code/artifacts/{artifact_id}/content
DELETE /v1/compliance/apps/code/artifacts/{artifact_id}
```

In order, these are List Code Artifacts, Download Code Artifact Version Content, Download Code Artifact Content, and Delete Code Artifact. Priya's tool can use the second for one chosen version and the third for the current content. The fourth is permanent: it deletes a Code Artifact and all its versions and cannot be undone.